An HTTP 200 from the Claude API doesn't prove that Claude's tool search succeeded. If the search breaks during execution, for instance on a malformed regex, the failure is reported in the response body. The `tool_search_tool_result` block then has `content` like this, with a code and a readable message:

```json
{
  "type": "tool_search_tool_result_error",
  "error_code": "invalid_tool_input",
  "error_message": "Invalid regular expression pattern: missing ) at position 1"
}
```

Checking for the type `tool_search_tool_result_error` is how an application detects it.